**Questions and answers on removed and replaced Zoom SDK calls**

The answers reflect the SDK Upgrade Guide, a reference file in the partner-built Zoom plugin of Anthropic's knowledge-work-plugins repository.

**Can `client.join()` still take `sdkSecret`?**
Not in v3.x. The guide shows `sdkSecret` in the v2.x call and marks it as removed in v3.x. The newer call carries a `signature` generated server-side, alongside `sdkKey` and `meetingNumber`:

```javascript
client.join({
  sdkKey: key,
  signature: serverGeneratedSignature,
  meetingNumber: number
});
```

**What action does the guide attach to that change?**
It tells developers to update to server-side signature generation, and it gives security as the reason.

**What replaces `ZoomMtg.init()`?**
In Web SDK 3.x, the replacement is `client.init()`.

**What replaces `getMeetingUUID()`?**
The guide names no new method for it. For Meeting SDK 2.x, its table of deprecated methods says to use the webhook payload.

**Is `startVideo()` enough on its own in Video SDK 1.8+?**
No. From Video SDK 1.8 onward, the guide describes video rendering as two steps, so `startVideo()` is followed by `renderVideo()`:

```javascript
await stream.startVideo();
await stream.renderVideo(
  document.querySelector('#video-canvas'),
  myUserId,
  1280, 720, 0, 0, 3
);
```

**What do the numbers in `renderVideo()` mean?**
After the canvas and the user ID, the arguments are width, height, x, y and quality. The example sets a width of 1280, a height of 720, x and y of 0, and a quality of 3.